An automation script at a language-learning company closes its storage incident silently once Anthropic's record of the bucket turns good again. Nobody outside the team hears about it, and a reviewer asks whether anything from the bad stretch went missing.

One step is absent from the script. With customer-owned storage on Claude Platform, when `status.healthy` is `true` after a failure, the organization should tell its Anthropic account team that the bucket works again. The account team can then confirm whether Anthropic needs to recover data from the time the bucket failed.

The value comes from this Admin API request, made with an Admin API key or an `org:admin` token:

```
GET /v1/organizations/external_storage/{external_storage_id}
anthropic-beta: efs-2026-10-01
```

The script can open a follow-up task to contact the account team whenever the field changes from `false` to `true`.